**`CLAUDE_CODE_DISABLE_RESPONSE_COMPRESSION`**

`CLAUDE_CODE_DISABLE_RESPONSE_COMPRESSION` makes Claude Code ask for model responses without compression. It was added in version 2.1.331 on November 23, 2026, for setups behind a proxy that cuts compressed responses off. The release came with a warning: at that time, the variable was not yet advised for self-hosted runners or for Remote Control.